**I dispatch a slash command with the Claude Agent SDK and a small turn limit, and sometimes I never get a `success` result. Why, and how should I handle it?**

The command is probably hitting the turn cap. When a command reaches the `maxTurns` limit in TypeScript, or `max_turns` in Python, the query ends with an error result in place of `success`. You have two remedies: raise the limit high enough for the work to finish, or wrap the `query()` loop in `try`/`catch` (TypeScript) or `try`/`except` (Python). The TypeScript version:

```typescript
try {
  for await (const message of query({
    prompt: "/code-review",
    options: { maxTurns: 2 }
  })) {
    if (message.type === "result" && message.subtype === "success") {
      console.log(message.result);
    }
  }
} catch (error) {
  console.error(`Session ended with an error: ${error}`);
}
```